Henrik builds an internal assistant for a manufacturing firm on top of Claude Code. His team wrote its own skills, and he wants the model to stop seeing the ones that ship with the product, so that only the team's additions are in view.

Claude Code 2.1.169, released June 8, 2026, added two controls for this: the `disableBundledSkills` setting and the `CLAUDE_CODE_DISABLE_BUNDLED_SKILLS` environment variable. Bundled skills are those included with Claude Code itself.

The reach is wider than the name suggests. Either control hides bundled skills, workflows and built-in slash commands from the model. Henrik should check first that nothing in his setup relies on the model using one of those workflows or built-in commands. He then turns on `disableBundledSkills` in settings, or uses the environment variable where his launch scripts make that easier.